**Q: I was told that the Foundry client in the Anthropic PHP SDK doesn't have `beta`, and neither does the Bedrock Mantle one. Is that still true?**

That information is out of date. Version 1.24.0 of the Anthropic PHP SDK, released on 2026-12-21, added `beta` to both the Foundry client and the Bedrock Mantle client. If `beta` is missing from either client in your project, check which version you have installed and move to 1.24.0.

The same release also added API support for Academy enrollments, so 1.24.0 is the version to look for if you need those from PHP as well.